To capture standard error output while running a query with the TypeScript Agent SDK, for instance to log it or keep it for later inspection, provide a function that accepts one string argument and has no return value. Its signature is `(data: string) => void`, and it is passed in the options under the name `stderr`.

```typescript
const errorOutput: string[] = [];

const options = {
  stderr: (data: string) => {
    errorOutput.push(data);
  },
};
```